**Blocking unattended use: consequences for Claude Duet for Mac**

An organization's block on unattended use removes two features from Claude Duet for Mac. Computer use, the beta feature in which Claude sees, clicks, and types in apps a member allows, isn't available. Folders, which let Claude search and read files in folders a member adds in Settings > This Mac, aren't available either. The rule is relevant to organizations on Team plans and to those on Enterprise plans, where the Mac app is in private beta.